Four weeks into a small Claude trial, a department head at a travel company is pressing to let everyone in, and the admin, Dele, wants something firmer than a good mood to decide on. Claude Academy's rollout playbook gives three exit criteria for the Pilot phase.

Weekly active users should exceed 70% by week 4. Each pilot department should have multiple repeatable use cases that are validated and documented. The champions, the adopters who lead their peers, should be willing and briefed to run a workshop for their teams.

Dele can also tell the department head what will differ afterwards. Between pilot and broad rollout, the usual changes are the governance posture (how freely skills and plugins are shared), new connectors cleared by security, and new departments onboarding with champions of their own.